Two fetches get Anthropic from a registered Okta custom authorization server to its JSON Web Key Set in Claude API Workload Identity Federation. The first retrieves the `.well-known/openid-configuration` document, which advertises a `jwks_uri`. The second retrieves the key set from that URI. A federation issuer for Okta turns on this behavior through JWKS discovery mode, declared in the issuer body as follows:

```json
"jwks": {"type": "discovery"}
```